On earnings mornings, a personal-finance newsletter publishes short company recaps drafted by Claude. Its developer maintains a fragile scraper that fetches regulatory filings so that editors can check each number against the company's own report.

The web search tool on the Claude API is worth trying in the scraper's place. On May 18, 2026, it started returning richer SEC filing data, meaning material that companies file with the SEC. The change made it easier to ground financial research agents, earnings analysis, and due-diligence workflows in primary sources with citations. Earnings analysis is what the newsletter does, so the developer can give Claude the web search tool and ask for recaps based on the filings. Editors then follow the citations back to the primary source when they verify a figure.